**A tutoring app whose students stop to work on paper**

In a maths tutoring app, most replies come quickly, but students sometimes spend fifteen minutes on a problem. The developer suspects those pauses raise the bill.

Claude's prompt cache stores the repeated start of a request, for 5 minutes by default. A 1-hour duration is also offered. The general rule on any Claude model: count the gaps between consecutive requests, and choose 1 hour once about 1 gap in 20 or more lasts between 5 minutes and an hour and few exceed an hour.

Model-specific rules override this one. On Claude Opus 5.5, Claude Sonnet 5.5, Claude Fable 5.1 and Claude Fable 5.2, certain pause patterns favour keep-alive requests, which are extra requests that refresh the 5-minute cache. He checks those rules first if the app runs one of these four models.